**Nesting inside a by-value `tool_addition` block**

A by-value `tool_addition` block has three levels on the Claude Messages API (beta header `inline-tools-2026-09-15`). The outer object has `type` set to `tool_addition`, its `tool` field holds an object of type `tool_definition`, and that object's `definition` holds the tool itself. For a custom tool, that means `name`, `description` and `input_schema`. The block is an item in the `content` array of an appended `role: "system"` message.

```json
{
  "type": "tool_addition",
  "tool": {
    "type": "tool_definition",
    "definition": {
      "name": "lookup_order",
      "description": "Look up an order by its number.",
      "input_schema": {
        "type": "object",
        "properties": { "order_number": { "type": "string" } },
        "required": ["order_number"]
      }
    }
  }
}
```